Publicly trusted roots are refused by Anthropic when they are offered as the certificate authority (CA) of a Claude Enterprise MCP tunnel. The type requirement asks for a private, self-signed root, and a root with public trust isn't private. This differs from how an intermediate CA is handled: an intermediate also fails the type requirement, but it uploads without an error instead of being refused.